**How to tell the domain, site and IP lists apart in Compliance API settings**

The Compliance API's effective settings response (`GET /v1/compliance/organizations/{organization_id}/settings`) includes several settings of type `string_list` that hold domains, sites or addresses. Each answers a different question, and some need a companion setting to be read correctly.

1. **For browser use, read the default policy first.** `claude_in_chrome_default_site_policy` ("Default for all sites") is `allow` or `block`. Under `allow`, Claude can use every site except those in `claude_in_chrome_blocked_sites` ("Blocked sites"). Under `block`, Claude can use only the sites in `claude_in_chrome_allowed_sites` ("Allowed sites"). A site that is missing from the blocked list may therefore still be blocked by the default.

2. **For code execution in chats and Cowork, read the template first.** `code_execution_domain_allowlist_template` ("Domain allowlist") decides the reach. The value `custom` allows the domains that admins added to `code_execution_domain_allowlist` ("Additional allowed domains"), `package_managers` allows those domains and package managers, and `full_egress` allows all domains. A null template together with an empty list is what you see while network access is off.

3. **For network addresses, check `ip_allowlist_ip_ranges`.** This list ("IP allowlist") holds the IP addresses and ranges that can access the organization. It is empty while the allowlist is off.

4. **For people's email domains, use the two membership lists.** `allowed_invite_domains` holds the email domains allowed for invitations, and Claude Team and Enterprise call it "Allowed email domains". Do not treat it as a hard boundary everywhere, because some Claude Console organizations can also invite people from other domains. `discoverable_domains` ("Discoverable", in the list of domains) holds the email domains whose users can find the organization and then join or ask to join.